**Permanent deletion under `transcripts/` in an EFS bucket: which session does it, and who can start one?**

Two controls apply in the Enterprise Frontier Safeguards (EFS) template for a customer-held Amazon S3 bucket. In the transcripts role's policy, a session with source identity `anthropic-efs-transcripts-removal` gets `s3:ListBucketVersions` and `s3:DeleteObjectVersion` under `transcripts/*`, so it can list versions and delete them permanently.

The trust policy then narrows who may use that identity, through the `OnlyNamedRolesMayRemove` deny statement:

```yaml
Condition:
  ArnNotEquals:
    aws:PrincipalArn: ["arn:aws:iam::804820989669:role/anthropic-storage-broker-transcripts"]
  StringEquals:
    sts:SourceIdentity: anthropic-efs-transcripts-removal
```

Only Anthropic's role `anthropic-storage-broker-transcripts` can assume the role with the removal identity. Any other principal is denied, including other `anthropic-storage-broker-*` roles.